The IP allowlist of a Claude Platform or Claude Enterprise organization has room for up to 1,000 entries. This list, part of the beta IP allowlisting feature, determines which public IP addresses covered requests may come from, and it applies to the entire organization. An entry is either one address or one CIDR range, in IPv4 or IPv6.